**Turning off plugin sources that run shell commands in Claude Code**

A plugin entry in a Claude Code marketplace can name a shell command, which runs on the user's machine and prints the path of the plugin directory. Entries built this way use the `command` plugin source type. An administrator who doesn't want that source type in use can switch it off, and the setting that does so is `disableCommandPluginSources`.